**`RecordingStatus` values in the Zoom Video SDK for Windows**

`RecordingStatus` describes the state of a cloud recording. The Windows Video SDK cloud recording guide in the Zoom plugin (anthropics/knowledge-work-plugins) lists five values for it:

| Status | Description |
|---|---|
| `RecordingStatus_Start` | Recording has started |
| `RecordingStatus_Stop` | Recording has stopped |
| `RecordingStatus_Pause` | Recording is paused |
| `RecordingStatus_Connecting` | Connecting to recording service |
| `RecordingStatus_DiskFull` | Recording stopped due to storage full |

Two of the five mean that recording has ended: `RecordingStatus_Stop`, and `RecordingStatus_DiskFull`, which also gives full storage as the reason.